Does a developer lose any Claude models by using one Bedrock entry instead of the other? As far as Messages API support goes, the answer is no. Amazon Bedrock offers the Messages API, Claude's direct prompting interface, as Available for all models. The identical status, Available for all models, holds for the second Bedrock entry among the seven supported platforms, which is called Amazon Bedrock (bedrock-runtime).